**I thought `max_tokens` capped just the visible reply. Since we migrated Claude Sonnet 4.6 to adaptive thinking, some fairly short replies end with `stop_reason` `max_tokens`. How?**

The limit has to accommodate the thinking as well as the answer. With adaptive thinking on the Claude API (`thinking.type` set to `"adaptive"`), depth comes from `output_config.effort`, and a `max_tokens` value sized for the reply alone may not leave room for both.

Two fixes exist. Raise `max_tokens`, or lower the effort level. In a Python SDK call that passes `max_tokens=16000` and `output_config={"effort": "high"}`, that means a larger number for the first or a lower level for the second. If you reduce effort, compare the levels on your own evaluations, and rerun a sample of real requests before moving more traffic.